According to its listing in the Claude marketplace, the Resolume Wire MCP Server lets AI assistants control Resolume Wire in real time. The listing says the server is used to build and manage node-based patches through natural language. It also states one version condition, "Requires Resolume Wire 7.26+", which means Wire must be at version 7.26 or later.